Total revenue, gross profit, net income and total operating expenses are the four figures a Xero month-end close needs from the Profit & Loss report, the same fields the QuickBooks path uses. In Anthropic's Small Business plugin, the month-end-prep skill gets them for the whole target month, using accrual accounting except when the owner keeps cash-basis books. The tool it names is `get_profit_and_loss`. That name, like the other Xero tool names in the skill, was taken from what the Xero connector publishes, so it needs checking against the connected server ahead of a first live close.